An engineer at an events agency has an app that fires many Zoom calls at the same moment, and he needs one place that controls how fast they go out.

For high-volume applications making many concurrent Zoom API requests, the rate-limiting guide in the partner-built Zoom plugin (Anthropic's knowledge-work-plugins repository) gives Strategy 3, a request queue. Its class is `ZoomRateLimitedQueue`:

```javascript
constructor(requestsPerSecond = 10, minDelayMs = 100) {
  this.queue = [];
  this.running = 0;
  this.maxConcurrent = requestsPerSecond;
  this.minDelayMs = minDelayMs;
  this.processing = false;
}
```

The first parameter, `requestsPerSecond`, defaults to 10 and is stored as `maxConcurrent`, so it acts as the maximum number of requests running at once. The second, `minDelayMs`, defaults to 100 and is used twice in the processing loop. The queue pauses that long after dispatching each request, and it pauses that long again whenever all slots are busy before it checks for a free one.